**Do 2,000 by 1,500 product photos use the same visual tokens on every Haiku model?**

*I assumed token use for an image depends only on the file's dimensions.*

It also depends on the model's image tier, which sets when an image is downscaled.

| Model | Tier | Downscales above |
| --- | --- | --- |
| Claude Haiku 5.5 | High-resolution | 2,576 pixels on the long edge or 4,784 visual tokens |
| Claude Haiku 4.5 and earlier Haiku models | Standard | 1,568 pixels on the long edge or 1,568 visual tokens |

Because Claude Haiku 5.5 has the higher thresholds, large images can count as more tokens there. A photo of 2,000 by 1,500 pixels uses about 2.5 times as many visual tokens on Claude Haiku 5.5 as on Claude Haiku 4.5, which raises cost.